A freelance developer in Denver spends his days in Claude Code and wants it to order a replacement keyboard and pay from his Shopify wallet. He checks Claude Code, then Cowork, then Claude, and finds no way to do it in any of them.

He is looking in the wrong products. Shop Pay, Shopify's wallet, is available only in Claude Duet, and for now it isn't offered in Claude, Cowork, or Claude Code. Claude Duet is a research preview for Pro and Max plans in the US, so both his plan and his location matter.

If he is on Pro or Max, he can open Claude Duet, select his avatar, select the option to connect payments, choose Shop Pay, sign in and approve access. He then asks Claude Duet for the keyboard and approves the purchase when asked.